Luis, a warehouse supervisor, has a team member expecting a baby who asks how much time off she can take. He doesn't know where the rule is written down and would like to simply ask. With Anthropic's HR Plugin, a people operations plugin for Cowork that also works in Claude Code, he can type the question naturally:

```
What's our parental leave policy?
```

No slash command is needed. The `employee-handbook` skill triggers automatically on a question like this and searches the connected knowledge base for the answer. That works because skills in the plugin are domain knowledge that Claude uses on its own when relevant, and `employee-handbook` is the one that answers questions about company policies, benefits and procedures. The search depends on having a knowledge base connected; the standalone route for policy lookup is to paste in handbook content.